**Dropping irrelevant ancestor instructions in a monorepo with Claude Code**

A developer working deep inside a large monorepo may find that Claude Code picks up CLAUDE.md instruction files from ancestor directories, carrying guidance unrelated to the current task. Those files can be skipped by listing their paths, or glob patterns that match them, in the `claudeMdExcludes` setting. The organization's centrally deployed managed CLAUDE.md is the exception, because no entry in that list removes it.